**Q: Aren't Claude's web search and web fetch tools redundant? Seems like one of them should be enough for a research prompt.**

A: They do different jobs, and a research prompt uses both. Take a Messages API request to `claude-opus-5-6` that enables `web_search_20250305` and `web_fetch_20250910` (with `"citations": {"enabled": true}` on the fetch tool) and asks, "Find recent articles about quantum computing and analyze the most relevant one in detail." The work is divided like this:

1. Web search finds candidate articles.
2. Claude selects the most promising results.
3. Web fetch retrieves the full content.
4. Claude writes a detailed analysis with citations.

Search handles discovery, and fetch supplies the complete text. Fetch could not do the first step alone, because it only loads URLs that already appeared in the conversation context.